**Appending `response.content` as the assistant turn (Claude API, Python SDK)**

`response.content` is the ordered list of blocks that Claude returned in one turn: `thinking`, `redacted_thinking`, `text` and `tool_use`. In a Claude Sonnet 5.5 conversation that combines thinking with tools, the whole list goes into the history as a single assistant message before the follow-up request:

```python
full_conversation.append({"role": "assistant", "content": response.content})
```

This keeps every block in its original order. The turn has to go back exactly as received, because thinking blocks are signed and bound to the conversation prefix, meaning the conversation up to that point.